**Getting an in-house plugin to chat users or to developers**

When a Team or Enterprise organization wants people in claude.ai chat and Cowork to have a plugin it wrote, the plugin has to land on their accounts, and organization settings on claude.ai do that. When the goal is to have the plugin installed on developers' computers by Claude Code itself, the mechanism is Claude Code managed settings. These are separate rollout routes with separate audiences: one works through member accounts and the other works through machines.